**Building user interfaces on Claude API citations**

Citation data from the Claude API, the structured information that ties Claude's claims to passages in supplied documents, can drive interactive elements in an application. A developer can add citation markers that users hover over to see exactly where information came from. Such an interface lets users see that answers are grounded in actual source material, verify them by checking the original document, and understand the context around each cited piece.